Forms of Germany and other countries, as well as the W-9, the I-9, the USCIS forms I-130 and N-400, and the DS-11 U.S. passport application, can be filled out from a chat with Claude. A person who has a task can also have the matching form found for it. The Basic Docs plugin's marketplace listing assigns both jobs to its `basicdocs-forms` component. Basic Docs submits nothing and says its help is not legal advice.